**A user steps away for ten minutes**

Consider a chat in which the Claude Messages API is holding the history and the user pauses for ten minutes. The server-side conversation has expired by then, since the limit is 5 minutes from the most recent request. Had a reply been stored during the pause, that countdown would have restarted. Deletion happens within 1 hour of the last use at the latest. These limits belong to message threads (beta), which the API provides on a best-effort basis.